**Q: After a customer approves Linked billing, how does Anthropic know where to send their browser? Where do I register that address?**

That address is the redirect URI: the location in your product that receives the browser once a customer approves. You enter it when you register your product with Anthropic as an OAuth app. In the Claude Console, open the OAuth apps page (platform.claude.com/customers/oauth-apps), click **Create**, and supply the app's name and redirect URI. The resulting app ties that redirect URI to a client ID. Not every address is allowed, because it must follow the redirect URI rules. Linked billing is in beta on the Claude API, and creating the app requires the Admin role.